An `opentelemetry-api` version below 1.57.0 breaks OpenTelemetry tracing in the Anthropic Java SDK. The SDK may not send spans to the tracer provider that the application registered, or it may not send trace context to the Claude API. The low version comes from another dependency in the project, which sets it. Upgrading `opentelemetry-api` to 1.57.0 or later resolves the problem.